# Decision guide: does the Pennylane connector for Claude fit your case?

Pennylane is an accounting platform, and its connector lets you put questions to Claude about your Pennylane records. Four checks show whether it suits what you want to do.

**1. Which plan are you on?** The connector is limited to Pennylane's paid plans, Essentiel and above. If your plan does not meet that condition, you do not have access.

**2. Can you already see the data in Pennylane?** Claude works with what the signed-in user is able to view. Each user's existing permissions still apply, so connecting Claude does not widen them. If an invoice or a financial statement is outside your permissions, it is outside Claude's access too.

**3. Do you want answers or actions?** The connector is read-only. It fits questions about invoices, bank transactions, the ledger, financial statements and VAT. It cannot create, modify or delete data in Pennylane, and it cannot move money. Asking about a supplier invoice is within scope, while correcting that invoice, removing a ledger entry or paying the supplier is not.

**4. Do you handle one company or many?** A user at an accounting firm can work across every client company in their portfolio, subject to the same permission limit as anyone else.

The connector is a match when you are on Essentiel or a higher plan, hold the permissions for the data in question, and need Claude to read your books without changing them.